**Question:** We deployed `managed-settings.json` for Claude Code and it seems to be ignored. How can I see why?

**Answer:** Run `/status` and look for the `Skipped sources` line, added in Claude Code 2.1.243. It lists managed settings sources that are present but not applied because a higher-precedence managed source is active, and `managed-settings.json` is one example of a source that can appear there. If your file shows up on that line, Claude Code found it, but another managed source with higher precedence is active, and that is the reason the file's settings are not being applied.